**Context-Switching Contract (Zoom plugin, Contact Center)**

The Context-Switching Contract is a set of rules in the partner-built Zoom plugin, part of Anthropic's knowledge-work-plugins repository, for handling changes of engagement in Zoom Contact Center integrations. It treats `engagementId`, the identifier of an engagement, as the primary state key. For messaging channels it says never to assume a single engagement in memory. It also calls for restoring state on each engagement context change.